A laundromat chain's developer defines a machine-status agent on AWS with a model and tools, and assumes its runs will simply act as whoever sent the request. She also wants an occasional repair run to act under a different IAM role, and is thinking of cloning the agent for that.

Claude Managed Agents on Amazon Bedrock (beta) handles identity with a field on the agent. Amazon Bedrock requires `execution_identity` when an agent is created, and it names the IAM role that the agent's sessions run as. Java and PHP spell it `executionIdentity`; C# and Go spell it `ExecutionIdentity`.

The role is a default that a session can replace by naming another role, so the repair run needs no cloned agent. AWS's page "Run your first agent on Amazon Bedrock AgentCore Runtime" shows the field's format and sample requests.